Every handoff in a business process is a point where the process could fail or be delayed. That risk is why handoffs count as waste in `process-optimization`, a skill from Anthropic's Operations plugin in the GitHub repository anthropics/knowledge-work-plugins. The skill has Claude document each handoff while mapping the current state of a process and then lists handoffs among the waste to identify in the next step.